The user-research skill in Anthropic's Design plugin, from the knowledge-work-plugins repository, contains a table of six research methods. They are user interviews, usability testing, surveys, card sorting, diary studies and A/B testing. For every method, the table gives three pieces of information: what the method is best for, the sample size, and the time it takes.